**Q: I'm new to this. Can you walk me through calling one of my MCP server's tools by hand to see if it works?**

Use the MCP Inspector from the Python MCP SDK. These steps are for version 2, after you've run `mcp dev mcp_server.py` and turned on the switch on your server's card. Suppose the server has a document reading tool called `read_doc_contents`:

1. Open the Tools tab and select `read_doc_contents`.
2. Enter a document ID in the `doc_id` field, such as "deposition.md".
3. Click Execute Tool.
4. Check the results for success and for the output you expected.

The same pattern works for your other tools: pick one, fill in its inputs, execute it, and read the result.